**Can I control which Node.js binary the Claude Agent SDK uses?**

Several Node versions on my machine. I want the agent to use the same one that's running my TypeScript script. Possible?

**Answer:** Yes, through the `executable` option of `query()`. The Claude Agent SDK launches a Claude Code CLI process as a subprocess, and `executable` tells it which Node.js binary to use for that. Left unset, it defaults to `"node"`. To use the runtime that is currently executing your code, pass `process.execPath`:

```typescript
import { query } from '@anthropic-ai/claude-agent-sdk';

const q = query({
  prompt: 'Check the project layout',
  options: { executable: process.execPath }
});
```

The option accepts a path to a Node.js binary.